**Plugins that outlast their owner's account**

Entries owned by people who no longer belong to a Claude Enterprise organization can show up in its plugin inventory. Removing a member does not remove the plugins in that member's personal marketplaces, and even a deleted account may leave them behind, so account deletion should not be relied on. They remain filed under the former member's `user_id`. To gather them for review and removal through the Plugins API, apply the `owner_user_id` filter.